Before a veterinary clinic's PHP appointment tool can have Claude draft its first reminder letter, the developer has to decide which call opens the integration. Her notes list "start the run" as step one, but nothing exists yet for that run to use.

In Claude Managed Agents, a run is a session, and a session needs an agent that already exists. The agent is the saved, reusable object that holds the model, system prompt and tools. A PHP integration therefore calls `$client->beta->agents->create()` first and `$client->beta->sessions->create` afterwards.

```php
$agent = $client->beta->agents->create(
    name: 'Reminder Writer',
    model: 'claude-opus-5-6',
    system: 'You draft appointment reminder letters.',
);

$session = $client->beta->sessions->create(
    agent: $agent->id,
    environmentID: $environment->id,
);
```

Here `$environment` is an environment created earlier. Agents persist, so in production the first call belongs in setup code, and later sessions reuse the stored agent ID.